Nine runs out of ten, a subtitle-generation service gets correct output. On the tenth, the files land in the wrong folder with the default frame rate. Its agent had run `cd` and `export` in a setup step and trusted both for the rest of the job.

The service uses Claude Managed Agents with async tools (beta, header `managed-agents-2026-04-01`), where the agent starts scripts that make tool calls. In a cloud environment, each thread has a single shell that all of its scripts share. The working directory and environment variables can carry from call to call, even across scripts, which explains the nine good runs. The shell can also restart at any time, which can explain the tenth.

Each `bash` call should therefore state its own directory and variables:

```bash
cd /work/episode12 && FPS=25 ./make_subtitles.sh
```